How many Anthropic images belong on the pre-install checklist? A developer at a solar panel installer asks this because her checklist, written for the research preview of MCP tunnels, names the proxy image `mcp-proxy` and has no row for a client.

The old list matched its time: the research preview's Helm chart 2 has no tunnel client image. The current release for Claude Enterprise ships two images, `tunnel-gateway` (the proxy) and `tunnel-client`, so the checklist needs a row for each.

Anthropic's release workflow signs the Helm chart and both images. Helm, Argo CD and Docker don't check those signatures, so she checks them before each install or upgrade. She takes the chart version and the three digests, each starting with `sha256:`, from the MCP tunnel releases page. She doesn't take them from the registry, because older signed releases also pass the signature check.